Memory store and memory name two different levels of the memory feature in Claude Managed Agents (beta). The memory store is the outer level: a container scoped to a workspace, whose contents survive from one session to the next. A memory is the inner level: one text document kept in that store, no larger than 100KB. The size limit is set per memory. The URL structure mirrors the nesting, with stores under `/v1/memory_stores` and their documents under `/v1/memory_stores/{memory_store_id}/memories`.